The data science team wants today's Claude Code rules with two settings changed. Marcus, the organization's Primary Owner, dreads retyping a long JSON policy just for them.

A group configuration in Claude Code server-managed settings can start from a copy. The feature needs an Enterprise plan, isn't available yet for organizations with HIPAA enabled, and requires an existing group, either synced through SCIM or managed as a custom group in the admin console.

1. On claude.ai, Marcus opens **Organization settings > Claude Code > Managed settings**.
2. He clicks **Add configuration** and picks the data science group.
3. He chooses a copy of the organization-wide configuration as the starting point, which keeps what members have today.
4. He edits the two settings and saves.

The copy matters because configurations don't merge. Members stay on the organization-wide configuration until he clicks **Switch to group-based configurations** and confirms.